**Undoing Claude's file edits in a Claude Code session**

Suppose Claude has changed several files and you want them back as they were. Claude Code has been recording Claude's file edits automatically during the session, and it keeps restore points for the edited files. Those restore points are called checkpoints, and the feature behind them is checkpointing. To use one, type `/rewind` in the session to bring up the rewind menu. Typing `/undo` does the same thing, because it is an alias for `/rewind`.